**Re-fetching before `ttlMs` expires**

`ttlMs` gives the number of milliseconds for which a Model Context Protocol (MCP) client considers a result fresh, but it does not forbid an earlier request. Under SEP-2549 (created 2026-04-09, Final), clients MAY re-fetch while the TTL is still running if they have reason to believe the data has changed. One such reason is an unexpected error on a tool call indicating that the method was not found or that the parameters were invalid. The SEP is a record of the accepted design, and the current specification carries the authoritative wording.